`event.processed_at == null` is the test that splits queued from processed for a `user.message` on a Claude Managed Agents stream. A true result means the message still waits, and a false result means the agent processed it at the time given. In this TypeScript loop, `onQueued` and `onProcessed` are your own callbacks that set pending and acknowledged UI state:

```ts
for await (const event of stream) {
  if (event.type === 'user.message') {
    if (event.processed_at == null) onQueued(event.id)
    else onProcessed(event.id, event.processed_at)
  }
}
```

`user.define_outcome`, `user.custom_tool_result` and `user.tool_result` arrive already populated and skip the queued state.